**I'm fairly new to this. Our engineers changed one of the AI systems we'd already logged with `/ai-inventory`, and it went past adjusting settings. Does the old classification still hold, or does something need redoing?**

It may need redoing. In the ai-governance-legal plugin of Anthropic's claude-for-legal repository, the `/ai-inventory` skill tells Claude to flag substantial modification. Whenever an AI system is modified beyond configuration, Claude is to prompt you to re-run `/ai-inventory classify`. The skill's stated reason is that modification can change role, meaning your organization's position for that system under the EU AI Act: provider, deployer, importer, distributor, authorized representative or product manufacturer. The skill assesses role per system, not per company, and it treats each role and tier combination as triggering a different set of obligations. The trigger for the prompt is a change that goes beyond configuration.